**Archera and Cloud Commitments in Claude**

Archera is a connector in the Claude marketplace on claude.com. It links Claude to a company's commitment portfolio on AWS, Azure and Google Cloud, so that a user can plan, analyze and act on those commitments in plain language without opening a dashboard.

A cloud commitment, as Archera uses the term, is one of three instruments: a Reserved Instance, a Savings Plan or a Committed Use Discount. Archera describes itself as a free platform and an AWS partner for planning, buying and managing these commitments across all three clouds. Its stated purpose is to enable companies "to understand and commit to the cloud on the best terms for their business."

The feature that Archera calls its differentiator is the Guaranteed Commitment. This is a standard cloud commitment that Archera stands behind. The customer receives committed-rate savings, but the term can be as short as 30 days instead of a 1- or 3-year lock-in. Archera says that the customer is covered if usage changes: the company either rebates what goes unused or releases the customer from the commitment entirely.

Archera also makes a claim about where its work takes place. According to the company, everything runs in the customer's own cloud account, and it names three practices that it does not use: account takeover, bulk-buy and arbitrage.